Claude Sonnet 5.5 subagents produced nearly the same score under three different orchestrators on Anthropic's internal defect-search benchmark, run on Claude Managed Agents. With each orchestrator at `high` effort, mean F1 and cost per run were 0.831 and $139 for Claude Opus 5.5, 0.825 and $172 for Claude Fable 5.1, and 0.833 and $165 for Claude Fable 5.2. Every one of these pairings scored above Claude Sonnet 5.5 working alone, which reached 0.760 for $103.